Restricting verified-domain connectors to the enterprise is a control on Claude's Enterprise plans. Connectors link Claude to outside apps and services, and this restriction lets Owners and Primary Owners prevent services on their verified domains from being connected to Claude accounts outside the organization. It concerns which Claude accounts may connect those services, which is a different matter from limiting the actions a connector can take.